**Keeping reasoning when leaving a Fable or Mythos model**

Carrying reasoning from the Claude Fable or Claude Mythos family to Claude Opus 5.6 works only if the thinking blocks came from Fable 5.2 or Mythos 5.2. Those two models also read each other's blocks and their own, and no other model with preserved thinking does, so a move down to Fable 5.1 leaves that reasoning unread. If the thinking came from Fable 5.1, Mythos 5.1, Fable 5, or Mythos 5, the destinations with preserved thinking that retain it are Fable 5.2, Mythos 5.2, Fable 5.1, and Mythos 5.1.